**Q: What's a "midput"?**

It is the name the user research (UXR) team gives to the half-finished work Claude makes between the inputs and the outputs, as reported in Kevin Martin's article "How the Claude Code team uses Artifacts" (December 16, 2026). The article applies the idea to software development: the input is often an idea or hypothesis, the midput is a prototype artifact, and the output is a formal CR, assuming the prototype holds up. Midputs appear among the article's examples of ephemeral artifacts, the things Claude makes for a single, typically short-lived purpose.